**I assumed my JSON schema is just more prompt text to the Claude API and gets handled like the rest of the request. Is it treated any differently?**

It takes a separate path. With structured outputs, the Claude API compiles your JSON schema into a grammar and caches it apart from the message content. The cache exists for optimization, and a schema stays in it for up to 24 hours, counted from the last time it was used.

The practical consequence concerns protected health information (PHI). Prompts and responses are protected under HIPAA safeguards, but cached schemas don't receive those same PHI protections. For that reason, PHI must be kept out of schema definitions, including property names, `enum` and `const` values, and `pattern` expressions.